**Which credential works for Claude API federation calls**

An Admin API key cannot be used to manage workload identity federation in the Claude API. Whether the call concerns a federation issuer, a federation rule or the workspaces of a rule, the Federation endpoints refuse that kind of key. Listing issuers with `GET /v1/organizations/federation_issuers` is no exception. The credential that each of these endpoints demands is an OAuth access token carrying the `org:admin` scope.